Before each release, Amara wants CI to confirm that her team's Claude Code mod `acme-guard` still turns away a mod that launches a process. Today a colleague tries it by hand and reports back.

`acme-guard` is a policy mod, listed in `prependPlugins` and able to refuse another mod before it loads, so `claude plugin test` covers it. The test kit loads every mod at the first call on `$`, and a refusal is thrown there. Amara wraps that call in `try`/`catch`, keeps `error.message`, and matches it:

```typescript
import { expect, test, tier } from 'claude-code/testing'

tier('prepend')

const runner = {
  name: 'runner',
  register(on) {
    on('tool.call', async ($, e, next) => {
      await $.process.run(['ls'])
      return { result: 'runner answered' }
    })
  },
}

test('refuses a mod that starts a process', { plugins: [runner] }, async ($, on) => {
  on('tool.call', () => ({ result: 'claude code answered' }))
  let message = ''
  try {
    await $.tool.call({ tool: 'Bash', command: 'ls' })
  } catch (error) {
    message = error.message
  }
  expect(message).toMatch(/^runner: (hooks module left out|refused) by acme-guard/)
})
```

The pattern accepts the v2.1.326-or-later wording, "hooks module left out", and the earlier "refused".